A service account, as the Anthropic Terraform provider's documentation defines it, is "a pure identity: name + org." It consists of a name and the organization it belongs to. Authorization is placed elsewhere: it "lives on whatever references it," and the documentation identifies those referencing objects as federation rules. This definition appears on the reference page for the provider's `anthropic_service_account` data source, which represents a named non-human identity within the caller's organization.